**Q: After updating Claude Code, my skills started appearing when I type `/`. I have a few I'd rather keep out of that list. Can I hide them?**

Yes, one skill at a time. Claude Code 2.1.0 (January 7, 2026) made skills from `/skills/` directories visible in the slash command menu by default, which is why they appeared without any action from you. The same release provided an opt-out. Add this line to the skill's frontmatter, the block of settings at the top of the skill file:

```yaml
user-invocable: false
```

A skill with `user-invocable: false` opts out of the slash command menu. Skills from `/skills/` directories that don't set it remain visible under the default.